**Archive Session on Amazon Bedrock with curl**

Archive Session, a beta Claude API endpoint for Managed Agents on Amazon Bedrock, can be called from a shell with one curl command. The command uses POST, sends no request body, sets two Anthropic headers and signs the request with AWS credentials. `$SESSION_ID` is the identifier of the session to archive.

```bash
curl https://bedrock.$AWS_REGION.amazonaws.com/anthropic/v1/sessions/$SESSION_ID/archive \
    -X POST \
    -H 'anthropic-version: 2026-10-21' \
    -H 'anthropic-beta: managed-agents-2026-04-01' \
    --aws-sigv4 "aws:amz:$AWS_REGION:bedrock" \
    --user "$AWS_ACCESS_KEY_ID:$AWS_SECRET_ACCESS_KEY" \
    -H "x-amz-security-token: $AWS_SESSION_TOKEN"
```